Rafael expects his plugins to refresh on their own in Claude Desktop on third-party (3P), as a friend's do at another company, but his Code sessions never update them. His company's configuration sets `inferenceGatewayAuthScheme` to `x-api-key`.

That setting is one of several cases in which Claude Code makes no automatic plugin updates:

- Tasks and Chat conversations
- All Code sessions when `inferenceGatewayAuthScheme` is `x-api-key`
- Code sessions on an SSH host or in WSL before Claude Desktop 20.3155.0, or before 19.39161.0 with the Enterprise Admin Console
- Code sessions that the organization's launcher starts, when the launcher passes on the environment variables that it receives

To get updates anyway, Rafael can set `FORCE_AUTOUPDATE_PLUGINS` in his own Claude Code settings, which turns the updates on in these Code sessions too. Updates reach plugins whose marketplace has auto-update on.